**Q: Summing daily distinct counts normally double-counts. Should I distrust the Claude Code session total over a date range?**

You can rely on it. In `GET /v1/organizations/analytics/users`, the field `claude_code_metrics.core_metrics.distinct_session_count` is indeed built by summing per-day distinct counts, both on aggregated rows and in date-range mode (requests that send `starting_date`). Double-counting would require one session to appear on two different days, and a Claude Code session essentially never spans a UTC day. In practice, then, the sum is the true number of distinct Claude Code sessions.

The field is typed as number or null, so your parser should accept both. Access to the endpoint requires a Claude Enterprise plan and an API key with the `read:analytics` scope.